A fresh benchmark does not make an old finding newsworthy, according to the instructions of Field monitor, the Claude Managed Agents quickstart for weekly what-changed briefs. A paper that merely restates a known result in that way is classed as noise. The opposite case is a team's blog post along the lines of "we shipped this in prod and here's what broke", and that is what the prompt calls signal.